**Q: I thought command-line flags always beat environment variables. So why does Claude Code ignore my `--effort` flag when `CLAUDE_CODE_EFFORT_LEVEL` is exported?**

For effort, the environment variable wins. `CLAUDE_CODE_EFFORT_LEVEL` outranks the `--effort` flag, the in-session `/effort` command, and both the `modelSettings` and `effortLevel` settings. A `maxEffortLevel` cap, however, still limits it. The variable sets the effort level for supported models and takes `low`, `medium`, `high`, `xhigh`, or `max`; which of those levels you can use depends on the model.

```bash
export CLAUDE_CODE_EFFORT_LEVEL=high
claude
```

If you want `--effort` or `/effort` to decide the level again, remove the variable from your environment before launching Claude Code.